`docker compose exec` is how a Docker Compose install of a Claude Enterprise MCP tunnel runs `doctor`, the tunnel client's diagnostic, when the client never connects. From the install's deployment directory:

```bash
docker compose exec tunnel-client /tunnel-client doctor --config /etc/tunnel-client/config.yaml
```

Fix whichever check fails. If the container isn't running, get the error from `docker compose logs tunnel-client` and look it up among the tunnel client errors instead. A research preview tunnel is covered by these steps only on release 3.0.0 or later.